`user.message`, the event that carries the user's input to a Claude Managed Agents session (beta), has to be sent before the TypeScript reference custom tool loop starts. The loop reads the session history on start and ends at once if the last turn there is over. The simpler streaming loop for custom tools reverses the order and opens its stream first:

```typescript
const stream = await client.beta.sessions.events.stream(session.id);
// simple loop only: send the user.message after this line
```